An engineer supporting a game studio's build team has a list of wishes. Something should run automatically just before Claude uses a tool. Claude should be able to reach the tickets in the studio's bug tracker. It should also be able to run the studio's asset-packing program from the command line.

A Claude Enterprise plugin, a package that extends Claude for an organization's members, has a component type for each wish. A **hook** is an action that fires on its own when an event occurs in a session, and the moment before Claude uses a tool is one such event. An **MCP server** is a Model Context Protocol connection from Claude to tools and data held in another system, which suits the bug tracker. A **CLI** is a command-line program the plugin lets Claude run, which covers the asset packer. The engineer can package all three in one plugin.